Sensitivity label blocking in the Claude Office add-ins (Excel, PowerPoint, Word, Outlook) follows the member's sign-in. The Microsoft Purview labels that a Claude organization chose are blocked for members who are signed in with an account in that organization. A Microsoft Entra tenant can also be connected by another Claude organization, and in that case the add-ins block the labels that either organization chose. The feature is available on Enterprise plans.